Before an application reads text out of a Claude Messages API response, it needs to know whether Claude finished, called a tool, was cut off, paused or declined. The `stop_reason` field supplies that answer, so response handlers should always inspect it. This Python dispatcher, with handlers the application writes itself, treats unlisted values such as `end_turn` as complete. Applications using structured outputs or strict tools also need a branch for `schema_enforcement_failed`.

```python
def dispatch(response):
    match response.stop_reason:
        case "refusal":
            return handle_refusal(response)
        case "pause_turn":
            return handle_pause(response)
        case "tool_use":
            return handle_tool_use(response)
        case "max_tokens":
            return handle_truncation(response)
        case "model_context_window_exceeded":
            return handle_context_limit(response)
        case _:
            return next((block.text for block in response.content if block.type == "text"), "")
```